A `handoff_request` from Renewal Watcher, the contract-renewal template in anthropics/claude-for-legal, is not limited to Slack delivery and can also route into two related agents. It goes to `deal-debrief` when a post-signature deviation check is needed, or to `playbook-monitor` when renewal-time deviations accumulate into a pattern. Named agents never call each other directly in this design; routing is the orchestrator's job.